After moving his project to a new folder, a game-tools programmer called Dev finds that a saved MCP Inspector server now starts in the wrong directory. His fix so far has been to delete the entry and type it in again from scratch.

The MCP Inspector CLI's `servers/edit` method changes an existing catalog entry instead. It can update the target, `-e` environment values, `--cwd`, `--header`, or `--protocol-era`. It can also turn on `--dpop` (sender-constrained OAuth tokens) or rename the entry with `--rename`.

```bash
mcp-inspector --cli --method servers/edit --server my-server --cwd ./new-folder
```

No connection is made during the edit. Only the writable catalog (`--catalog`, `MCP_CATALOG_PATH`, or the default) can be changed, and `--config` is refused. With an in-memory secret store, edits that supply `-e` values, as well as `--rename`, are refused.